SMS campaigns in a Brevo account are covered, on Claude's side, by three tools sharing the `sms_campaigns` prefix. Two have get in their names and differ only by a plural ending: `sms_campaigns_get_sms_campaigns` and `sms_campaigns_get_sms_campaign`. The third, `sms_campaigns_create_sms_campaign`, has create in its name. All three come with Brevo, the plugin in the Claude marketplace that connects a user's Brevo account to Claude.